**Q: I thought Claude in VS Code only sees linter and compiler errors right after it edits a file. Do I need to paste in what the Problems panel shows?**

Your understanding matches the older behavior. Claude Code 2.1.285, released on September 29, 2026, gave the VS Code extension an on-demand diagnostics tool. With that tool, Claude in the panel can read the current errors and warnings from VS Code's Problems panel at any time, not only right after it edits a file.

So if you changed the code yourself and new warnings appeared, you can ask Claude in the VS Code panel about what the Problems panel currently lists, without waiting for Claude to make an edit of its own.